# Design note: two MCP contribution paths that begin with agreement

In the Model Context Protocol (MCP) project, a larger SDK change and a protocol proposal both ask a contributor to reach agreement with others first. The place, the people and the deliverable differ.

**SDK and tool changes.** The issue is where agreement happens. A contributor takes one marked `good first issue` or `help wanted`, or opens a new one. A small bug fix can go ahead, but for anything bigger the approach is settled in the issue before any code is written. There is no single rulebook across repositories: each sets its own terms, and in some a pull request without an assigned issue gets closed. The contributing guide says whether assignment must be requested, and where no guide exists the repository's channel (`#python-sdk-dev` is one example) is the place to ask. How quickly issues are triaged follows from the SDK's tier, which the SDK list displays.

**Protocol changes.** Here the working group is where agreement happens. The author writes the Specification Enhancement Proposal (SEP) once the group has consensus, and unfinished work stays in a draft pull request until a group agrees to be sponsor. The SEP should come with a prototype that meets the Prototype Requirements, and the author should weigh shipping the idea as an extension if its shape permits.

**Who submits a SEP.** The author is expected by the last stage to be a working group member with access to open pull requests on the specification repository. An author still lacking that access relies on the group's leads, who open the pull request. Presenting the SEP to the Core Maintainers for review falls to its sponsor.